**`marketplace_id` on List Plugins**

`marketplace_id` is an optional string query parameter of List Plugins (`GET /v1/organizations/plugins`) in the Claude API. When it is set, the response contains only the Plugins in that one plugin marketplace. Marketplace IDs are prefixed `marketplace_`. List Plugins is part of the Plugins API, available to Claude Enterprise organizations only and not to those with HIPAA readiness enabled.

```bash
curl 'https://api.anthropic.com/v1/organizations/plugins?marketplace_id=marketplace_01HxQ3v9KpZ2mTn8RwLc4Ys7' \
    -H 'anthropic-version: 2026-10-21' \
    -H "Authorization: Bearer $ANTHROPIC_API_KEY"
```